**How the end-to-end judge works in the Claude Cookbook RAG guide**

Retrieval Augmented Generation (RAG) lets Claude answer from a knowledge base, and the Claude Cookbook guide "Retrieval augmented generation" (published July 2, 2024) measures the final answers with a second model acting as judge. For every test question the judge sees two texts: the Generated Answer from the RAG pipeline and a reference called the Correct Answer. Its verdict comes back as XML. A `<content>` element wraps an `<explanation>` and an `<is_correct>` value, which is either true or false:

```xml
<content>
<explanation>The Generated Answer is correct. ...</explanation>
<is_correct>true</is_correct>
</content>
```

In the recorded run, Claude 3 Haiku generated the answers and Claude 3.5 Sonnet judged them. Claude 3.5 Sonnet graded on substance. An answer passed when it carried the meaning of the reference, and neither different phrasing nor added detail was held against it, provided that nothing contradicted the reference and no critical information was absent. An answer failed when it omitted key points of the reference, and implementation details that might have been useful in their own right did not make up for the gap.

The evaluation covers 100 questions and reports its progress as a running accuracy, for example:

```
Processed 20/100 questions. Current Accuracy: 0.7000
```

Questions took about 5 to 6 seconds each in that run. Absolute scores will differ when the notebook is re-run on current models.